# Design note: instructions for scripted Claude Code runs

**Context.** Our scripts launch Claude Code with `CLAUDE_CONFIG_DIR` set, the environment variable that names the configuration directory. The runs make commits, and they should keep using the personal instructions in `~/.claude/CLAUDE.md`. This note records four decisions.

**1. Import the existing user file.** Once `CLAUDE_CONFIG_DIR` is set, Claude Code v2.1.347 or later can stop loading instruction files from `~/.claude`. A one-line import in the `CLAUDE.md` of the configuration directory keeps the existing file loading:

```bash
echo '@~/.claude/CLAUDE.md' >> "$CLAUDE_CONFIG_DIR/CLAUDE.md"
```

**2. Put system-level text in a flag.** Instructions that should sit at the system prompt level go through `--append-system-prompt`. The flag is supplied when Claude Code launches, which suits scripts and automation such as ours better than interactive sessions.

**3. Remove competition over commit rules.** Our CLAUDE.md, the markdown file of persistent instructions, defines how commits and pull requests should look. Claude Code contributes guidance of its own on those topics, and the two can compete. The `includeGitInstructions` setting turns off the built-in rules, and the `attribution` setting changes the attribution text. We will use the first, because our rules are meant to replace the built-in ones.

**4. Log what loads.** We want a record to consult after a run. The `InstructionsLoaded` hook gives us one: it can log which `CLAUDE.md` and rules files were loaded, when each loaded and why. That output is useful for debugging path-specific rules, and for files in subdirectories that load lazily.